Hannah maintains a Claude Code theme mod for her studio. After she added sound, colleagues on older versions reported that dark mode stopped applying too in the Desktop app's Code tab.

A refused `$.theme.set` call sets nothing, and Claude Code versions before v2.1.329 reject a call that includes `sound`. The whole theme went down with it. Her mod should try the full theme, log any error to the transcript, and set the theme again without sound, inside its `session.start` hook:

```javascript
const look = { overrideColorScheme: 'dark' }

const sound = {
  ambience: { layers: [{ wave: 'brown', drone: true, gain: 0.2 }] },
}

export function register(on) {
  on('session.start', async ($, e, next) => {
    try {
      await $.theme.set({ ...look, sound })
    } catch (error) {
      $.ui.log(error.message)
      await $.theme.set(look)
    }
    return next(e)
  })
}
```

`look` is the rest of the theme, here dark mode. Colleagues whose version refuses `sound` still get it.